Kofi's design studio is bringing its staff into one Claude organization. He has a personal Pro account with a prepaid balance he bought from Anthropic on the web, and he is rushing to burn through it before the move so that nothing is lost.

The rush is unnecessary. His balance consists of usage credits, which fund pay-as-you-go use past a paid plan's limits. Credits purchased directly from Anthropic are refunded in four situations: upgrading to Team in place, moving a personal account to an organization (with Bring what you can, for example), closing it with Start fresh, or having the account close at a domain claim deadline. Kofi's move qualifies. Credits he has already spent are never refunded, and simply canceling or deleting an account brings no refund.